**Where do I read or change the account-level setting for Cisco/Polycom rooms in Zoom's CRC API?**

Both actions use one path in the Zoom Conference Room Connector (CRC) API, `/crc/managed_rooms/account_setting`. These two operations make up the whole Account tag in the Zoom plugin's reference in Anthropic's knowledge-work-plugins repository:

```
GET   /crc/managed_rooms/account_setting
PATCH /crc/managed_rooms/account_setting
```

GET reads the Cisco/Polycom room account setting, and its operation ID is `getCiscoPolycomRoomAccountSetting`. PATCH updates that setting under the operation ID `UpdateCiscoPolycomRoomAccountSetting`. The first ID begins with a lowercase letter and the second with a capital. Although the path starts with `/crc/managed_rooms`, the operations are tagged Account and not Cisco/Polycom Rooms.